Two minutes is the stated time for the shorter way to set up Anthropic's `employment-legal` plugin. In that time the user supplies a role, practice setting, integrations and the list of states and countries where employees work. Termination risk flags, severance posture and handbook policies get working defaults, and every item not asked about is tagged `[DEFAULT]` in the config. This is the quick start path of the `cold-start-interview` skill in the claude-for-legal repository.